# A note to the new FinOps analyst about Claude Code spend

Welcome. You'll often be asked what each engineer spends on Claude Code, so here is how our Claude Console organization gets the answer.

The number comes from the cost endpoint of the Usage and Cost Analytics API, which is in beta. Filter to the product and group by actor, the identity that made each request. We authenticate with a Console Admin API key.

```bash
curl --globoff "https://api.anthropic.com/v1/organizations/analytics/cost?\
starting_at=2026-09-01T00:00:00Z&\
ending_at=2026-10-01T00:00:00Z&\
products[]=claude_code&\
group_by[]=actor" \
  -H "anthropic-version: 2026-10-21" \
  -H "anthropic-beta: analytics-usage-cost-2026-08-24" \
  -H "x-api-key: $ANTHROPIC_API_KEY"
```

Not every row will be a person. Grouping by `actor` with no type filter also yields rows for non-user identities, plus an `actor: null` row that collects unattributed usage. When a manager wants people only, append `actor_types[]=user_actor`. That pairing gives one row per user, the result that Claude Enterprise organizations get from the legacy `user_usage_report` and `user_cost_report`.

Some requests are about activity more than money. Because we're a Claude Console organization, you can also call the Claude Code Analytics API, which reports per-user Claude Code activity. The cost figure it returns is an estimate, so label it that way if you quote it.

Finally, when you break costs down by workspace you may meet a `workspace_id` that nobody recognizes. Pass it to Get Workspace before chasing anyone. If the response has `"name": "Default"`, you've found our organization's default workspace.